A marketing agency's agents post campaign updates to a third-party service, using a token stored as a vault credential in self-hosted Claude Managed Agents. Last week the team replaced that token in the vault. Now they are restoring a backup from two weeks ago and assume the old token is gone for good.

The old token returns with the backup. A restored database holds the secrets that existed when the backup was taken, and the server can use them as soon as it starts. A change made in the vault afterward is among the writes that a restore discards.

For every vault credential that you replaced or removed since the backup, revoke the earlier one at the service that issued it. For the agency, that means revoking the old token at the third-party service. In the restore sequence, this comes after the database swap and before the server starts.